Reading an incident template at a parking-garage operator, an on-call engineer hits a field labeled "interface edition used by the request." The Python job that summarizes attendant reports with Claude never sets such a value, and she isn't sure what to write.

An API version is involved in every request to the Claude API. When the call goes through the Anthropic Python SDK, the SDK's major version decides it: requests use the API version that was current when that major version was released. So the way to fill the field is to find the SDK's version first:

```python
import anthropic

print(anthropic.__version__)
```

The first number of the result is the major version. If it reads 2.0.0, for instance, the job is on the first release that uses API version `2026-10-21`. Moving to a new API version later means upgrading to a new major version.